**Claude Code keeps sending data to the old collector**

Ravi's company moved to a new telemetry collector. As the IT administrator, he updated `OTEL_EXPORTER_OTLP_ENDPOINT` in Claude Code's managed settings, yet terminal sessions still report to the previous host.

The cause is a setting in the Enterprise Admin Console. When an administrator fills in **OTLP endpoint** under **Telemetry & updates**, the Claude Code terminal sessions that export there don't follow the organization's endpoint, protocol, or gRPC certificate variables. Setting `OTEL_EXPORTER_OTLP_ENDPOINT` doesn't redirect them, even when it is placed in managed settings: those sessions continue exporting their OpenTelemetry data to the console's collector.

To send the data somewhere else, Ravi opens the Enterprise Admin Console, goes to **Telemetry & updates**, and changes the **OTLP endpoint** field to the new collector's address.